A developer supporting a sales team is reading the tool calls from a lead-loading run. He sees the same ID twice in the enrollment call and a setting about other campaigns, and wonders whether either is a mistake.

Both are intended. The `sequence-load` skill in the Apollo plugin for Claude Code and Cowork enrolls contacts in an Apollo.io sequence with the tool `mcp__claude_ai_Apollo_MCP__apollo_emailer_campaigns_add_contact_ids`, set up this way:

- `id`: the sequence ID
- `emailer_campaign_id`: the same sequence ID
- `contact_ids`: the array of created contact IDs
- `send_email_from_email_account_id`: the chosen email account ID
- `sequence_active_in_other_campaigns`: `false`

The skill specifies the sequence ID for both `id` and `emailer_campaign_id`, which explains the repetition. It calls `false` the safe default for `sequence_active_in_other_campaigns`. The other values come from earlier steps, where the contacts were created and the sending account was selected.